**Worked example: planning an offsite with Claude Tag in a Slack group DM**

Anthropic's changelog entry of October 2, 2026 on Claude Tag, the feature that responds to @Claude requests in Slack, pictures a group DM (a direct message among several people) containing Mila, Theo and Claude. The scenario can be followed through four questions.

*Is their plan covered?* On October 2, 2026, Claude Tag was a beta feature on the Team and Enterprise plans. Suppose Mila and Theo's organization is on Team, one of those two plans.

*How does Claude join?* Whoever creates the group DM includes Claude among the people in it. Theo then mentions @Claude and asks for an offsite agenda, and Claude posts a draft in reply.

*What if Mila writes without tagging Claude?* Suppose she posts a new top-level message, meaning one in the main conversation and not a thread reply, telling Theo that the afternoon looks too full. Claude reads it, because it reads every top-level message in the group DM. It may respond even though she did not mention it. Anthropic's wording is "may reply without a mention," so a response is possible but not guaranteed.

*Where does the cost go?* The charge for Claude's work in the group DM goes to their organization. It is not billed to Theo's seat, even though he made the request.